A Claude Desktop user who presses Cmd+. on a Mac, or Ctrl+. on Windows or Linux, expecting the sidebar to open or close will see it stay put. That sidebar shortcut was dropped in v2.9939.2, released on 2026-09-24. The key combination that still toggles the sidebar is Cmd+B, which is Ctrl+B on Windows and Linux.